Whether a Zoom RTMS media message needs decoding depends on its type. Transcript (17) and chat (18) messages need none: the Zoom plugin's RTMS lifecycle guide, in anthropics/knowledge-work-plugins, prints `msg.content` as text next to `msg.user_name`. Audio (14), video (15) and screen share (16) arrive as base64, and the guide passes the decoded bytes on with the user name and `msg.timestamp`. The decoding call is `Buffer.from(msg.content, 'base64')`.

```javascript
case 16:  // Screen share
  const shareBuffer = Buffer.from(msg.content, 'base64');
  processScreenShare(shareBuffer, msg.user_name, msg.timestamp);
  break;

case 18:  // Chat
  console.log(`[Chat] ${msg.user_name}: ${msg.content}`);
  break;
```